To index videos, search them, or analyze them with a multimodal AI platform, the Claude plugin marketplace lists a plugin built for video AI integration. Its description reads: "Index, search, and analyze videos using TwelveLabs' multimodal AI platform." The plugin is named TwelveLabs, after the platform it draws on, and the marketplace marks it as Anthropic verified.